Solvers who come back to last week's puzzle in a crossword hint app get a failure instead of a hint. The Go backend had uploaded that week's clue sheet for Claude with a seven-day lifetime, and it still sends the saved identifier with each question.

That is how expiry works in the Files API on Claude Platform: a Claude API message that references an expired file fails. The lifetime comes from `ExpiresInSeconds` at upload and can't be changed afterward, so clue sheets that stay in use need a longer value from the start (up to 7,776,000 seconds, or 90 days) or no expiry at all.

The failed message says nothing certain about whether the content is gone, because expiry isn't a guaranteed-deletion control. Before depending on it for data handling, read File expiration at `https://platform.claude.com/docs/en/build-with-claude/files.md`.